A regional bakery chain plans its daily production with agents on self-hosted Claude Managed Agents. Last week's upgrade caused trouble, so the operator redeployed the previous release, and it refuses the database. The upgrade migrated that database, and the old release won't accept the result.

This is the case that a database restore exists for. A restore replaces the deployment's database with a backup and starts the release that the backup came from, so the release and its data match again.

The price is lost data. A restore discards everything that clients have written since the backup started. For the bakery, a week of planning activity recorded after that moment disappears from the database. The cutoff is the time the backup began, not the time it finished, so the operator should use that start time when telling store managers what will be gone.